A grant-writing service has a home-made fix for proposals that stop early: it pastes the half-finished text into the next request and asks Claude to keep going. The developer is replacing that code with something the API supports directly.

Resumable Messages, in beta on the Claude API, defines the steps. The first request sends the `resumption-2026-10-08` beta header and `"resumption": {"type": "enabled"}`. When the response pauses with a resumption token in `stop_details.resumption`, the application resumes like this:

1. Send the same request again.
2. Add an assistant message that holds the complete blocks from the paused response's `content`.
3. Put the token in `resumption`.

The pasting step goes away. Unfinished items from `incomplete_content` are not sent back, because the token stands for the incomplete block and the API replays it on resume. Claude then continues the proposal from its stopping point.